A data scientist has a forecasting library written in Python and wants Claude to call it without her writing much plumbing. The `build-mcp-server` skill in the mcp-server-dev plugin recommends FastMCP 3.x, published as `fastmcp` on PyPI, when the user prefers Python or is wrapping a Python library. It describes the framework as decorator-based with very low boilerplate for building a Model Context Protocol (MCP) server. The skill adds a warning about a name collision that could send her to the wrong code: the FastMCP it means is jlowin's package, not the frozen FastMCP 1.0 bundled in the official `mcp` SDK. So she should reach for the `fastmcp` package rather than the version that ships inside `mcp`.